A product designer finds that a paragraph of numbers about paying off debt is hard to read. She wants the assistant to drop a chart into the conversation at the moment it matters, and asks how that could be wired.

The copilot-kit-ag-ui quickstart in the anthropics/claude-quickstarts repository does this with generative UI, meaning interface components that appear when the agent calls a tool. It defines four visual tools: payoff timeline, growth projection, budget breakdown and scenario comparison. They are passed as `backendTools` to `@ag-ui/claude-managed-agents`, the adapter between Claude Managed Agents and AG-UI.

The adapter registers the tools on each session, streams every call to the browser as `TOOL_CALL_*` events, and posts the handler's acknowledgement back so the turn keeps flowing. In the browser, CopilotKit's `useRenderTool` mounts an interactive React component inline in the chat.